**Q: We've got several deals going and to-dos scattered everywhere. How does the deal-tracker skill in Anthropic's investment-banking plugin organize them?**

It puts them in one running action item list that spans all deals. The deal-tracker skill (repository anthropics/financial-services) gives that list six columns: Action, Deal, Owner, Due Date, Priority and Status. Priority is P0, P1 or P2, and Status is Open, Done or Blocked. The Deal column shows which deal each task belongs to. The skill also warns about vague entries: "Action items without owners and due dates don't get done — be specific". Each to-do should therefore have its Owner and Due Date filled in.